A model name is easier to change when a notebook defines it as a constant. A Claude Cookbooks setup cell can do so right after loading environment variables:

```python
load_dotenv()

MODEL = "claude-sonnet-5-5"

client = anthropic.Anthropic()
```

That excerpt is from the setup template of the cookbook-audit style guide in anthropics/claude-cookbooks. The same guide uses `MODEL = "claude-haiku-4-5"` in its good example, where a comment states the ease-of-change rationale.